`aws logs filter-log-events` is one of two ways to monitor a live run of Anthropic's archived riv2025-long-horizon-coding-agent-demo. It is pointed at the CloudWatch log group `/aws/bedrock-agentcore/runtimes/<YOUR_RUNTIME_ID>-DEFAULT`. The other way is to list commits on the `agent-runtime` branch with `gh api`. A stuck session is stopped with a make target, using the session ID from the GitHub issue comment.

```bash
gh api "repos/YOUR_ORG/YOUR_REPO/commits?sha=agent-runtime&per_page=5" \
  --jq '.[] | .sha[:8] + " " + .commit.author.date + " " + (.commit.message | split("\n")[0])'

make stop-session SESSION_ID=<id-from-issue-comment>
```